**Why an attachment keeps getting refused**

Daniel automates expense reports: Claude fills in a web form through a browser and should attach a scanned receipt. Every attempt to attach the file is refused, and the model never learns where downloads were saved.

That is the default behavior of the Anthropic Python SDK's browser toolset (`browser_toolset_20260801`). Without the `file_policy` option, uploads are refused and download paths stay hidden. The option takes a `BetaFilePolicy`, such as `BetaLocalFilePolicy`, which the SDK ships, and the SDK runs it on each `file_upload` call.

The caution has a reason: `file_upload` lets the page the model is browsing read files from the browser host. Daniel should therefore either pass a `file_policy` or leave `file_upload` off. The member is also off by default, so using it means enabling it in the `configs` option, which requires a `confirm` callback.